# Incident review: 400 errors after enabling async tools in the Claude API

**Background.** Async tools let an application answer a slow tool call right away and send the real result later. Our export agent adopted them so that a long report job would not hold up the conversation.

**What happened.** The agent's fallback path sent the same request to a second model, and those requests came back with 400 errors. Each failing request carried the `wait_20261101` tool, and some also held a `tool_result` block with `status: "running"`.

**Cause.** The fallback model does not support async tools. On a model whose `async_tools.supported` flag is `false`, either of those two elements is enough to produce a 400 error.

**How we could have known.** The Models API's List Models endpoint (`models/list`) describes every available model with `max_input_tokens`, `max_tokens`, `line` and a `capabilities` object. We were reading only the two token limits. The `capabilities` object also holds `async_tools`, alongside `thinking.types.disabled`, `thinking.types.between_tools`, `server_tools` and a top-level `code_execution`.

**Fix.** The router now checks the entry first (Python, with `entry` as one model's record parsed to a dict):

```python
def can_try_async(entry):
    return entry["capabilities"]["async_tools"]["supported"]
```

**Remaining risk.** The function is named `can_try_async` on purpose. A `true` value removes one cause of rejection, and others remain: the API can refuse a call that can't be async, and it can refuse async requests from an organization with HIPAA readiness enabled. The thinking and server tool flags have the same limit, since a disallowed effort level or an organization setting can still fail a request. Error handling around the call therefore stays in place.